**The last expression's value is the result**

A snippet of JavaScript runs inside a webpage, and the value of its final expression is returned as text. No `return` statement is involved, because Claude supplies an expression. On the Claude API, this behavior comes from one optional member of the browser use tool, a client toolset whose calls your application executes in its own browser. The member is `javascript_exec`. It is disabled by default and should be used only where the session holds no credentials. This entry in `tools` turns it on:

```json
{
  "type": "browser_toolset_20260801",
  "configs": {
    "javascript_exec": { "enabled": true }
  }
}
```